**Reference card: the methods on `client.messages.batches` (Python)**

The Anthropic Python SDK groups its calls for Claude's Message Batches API, which runs Messages API requests asynchronously, under one namespace.

| Method | Argument | What it gives back |
|---|---|---|
| `create()` | `requests=requests` | A batch object with an `id` |
| `retrieve()` | The batch ID | The batch with its current `processing_status` |
| `results()` | The batch ID | One item per result, to iterate over |
| `cancel()` | The batch ID | The batch, with `processing_status` showing `"canceling"` |
| `list()` | For example `limit=20` | An object that auto-paginates when iterated |

**Where the ID comes from.** After `batch = client.messages.batches.create(requests=requests)`, the value `batch.id` is what the three middle methods expect.

**Order of calls.** Anthropic's end-to-end example repeats `retrieve()` with a ten-second pause and asks for `results()` only when the status has reached `"ended"`:

```python
while True:
    batch = client.messages.batches.retrieve(batch.id)
    if batch.processing_status == "ended":
        break
    time.sleep(10)
```

**Stopping a job.** A batch is halted with `cancelled = client.messages.batches.cancel(message_batch.id)`.

**Seeing all batches.** This loop continues past the first page without extra code:

```python
for batch in client.messages.batches.list(limit=20):
    print(batch.id, batch.processing_status)
```

**Paging by hand.** Code that wants to control each step can keep the returned page and use its three methods, `has_next_page()`, `get_next_page()` and `next_page_info()`. The same page exposes `data`, the items it holds, and `last_id`, the cursor.